# Reading guide: one Python handler, three kinds of tool turn

The program below uses the Anthropic Python SDK and `claude-opus-5-6`. Its `tools` list holds a server tool, which the Claude API runs, next to a user-defined client tool, which your code runs.

```python
client = anthropic.Anthropic()

tools = [
    {"type": "web_fetch_20250910", "name": "web_fetch", "max_uses": 5},
    {
        "name": "run_command",
        "description": "Run a shell command on this computer and return its output.",
        "input_schema": {
            "type": "object",
            "properties": {
                "command": {"type": "string", "description": "The command to run"}
            },
            "required": ["command"],
        },
    },
]
messages = [{"role": "user", "content": "Summarize https://example.com/article and run uname -a."}]

response = client.messages.create(
    model="claude-opus-5-6", max_tokens=4096, tools=tools, messages=messages
)

tool_results = [
    {"type": "tool_result", "tool_use_id": block.id, "content": run_my_tool(block)}
    for block in response.content
    if block.type == "tool_use"
]

if response.stop_reason == "tool_use" and tool_results:
    continuation = client.messages.create(
        model="claude-opus-5-6",
        max_tokens=4096,
        tools=tools,
        messages=[
            *messages,
            {"role": "assistant", "content": response.content},
            {"role": "user", "content": tool_results},
        ],
    )
```

`run_my_tool` stands for your own function that returns the tool's output. The filter on `block.type` means `server_tool_use` blocks never receive a `tool_result` from you, and the second call reuses the first call's `tools`.

Trace it through each case:

- **Both tools called together.** The list has entries for `run_command` only, the condition is true, and the deferred fetch runs on the continuation.
- **Only `run_command` called.** The path is identical, with nothing deferred.
- **Only `web_fetch` called.** The list is empty and the branch is skipped, which is right because server results are normally in the response already. If such a turn comes back suspended, for example with `pause_turn`, re-send it as-is instead.